During code review for a car-wash franchise's scheduling assistant, a reviewer spots that the Approve button sends an identifier starting with `toolu_`. The author had matched it to the field name, `tool_use_id`.

Claude Managed Agents expects a different value there. A `user.tool_confirmation` event, which approves or denies a paused tool call, must carry in `tool_use_id` the event ID of the event that triggered the pause. Event IDs start with `sevt_`, and a `toolu_` ID is not the right one. The triggering event is `agent.tool_use`, `agent.mcp_tool_use` or `agent.custom_tool_use`, so the button should store that event's ID when the pending action is shown:

```json
{ "type": "user.tool_confirmation", "tool_use_id": "sevt_abc123", "result": "allow" }
```

This holds for pauses under `always_ask` and under `auto`. A confirmation for an event whose `evaluated_permission` is not `"ask"` is rejected with a 400.